**My Claude app mixes tools, screenshots and thinking. Which of my settings have to stay put for cached prompts to keep working?**

Prompt caching on the Claude API works alongside tool use, vision and thinking, but these changes between requests put the cache at risk:

- **Images:** changing whether the prompt contains images breaks the cache.
- **Tools:** modifying tool use settings breaks it too.
- **Thinking:** switching thinking modes, or changing the budget in extended mode, invalidates cached message prefixes. Cached system prompts and tools can be invalidated as well, since the thinking configuration is rendered into the prompt.
- **Effort:** changing the `output_config.effort` value can have the same effect as changing thinking parameters.

For your screenshots, note that going from a prompt without images to one with them counts as such a change.